Automations that only their author can run are hard to hand off, and that was the problem Miro's Kate Hostetler said she had. In her experience Claude Code had a steeper learning curve and an intimidating terminal, which kept most of her early automations locked to her. She also recalled that collecting, reconciling and sharing context from Slack threads, meeting notes, emails, docs and Miro boards took more of her time than actual thinking. Hostetler told Anthropic that the gap was closed by a more approachable and collaborative product, Claude Cowork.